An engineer at a museum is planning a cataloguing tool that takes in object photographs and long archive notes. She is considering Claude Opus 4.8 and wants to confirm its limits and features before writing code.

The Claude Models API describes the model under its ID, `claude-opus-4-8`. The response shows `max_input_tokens`, the context window, as 1000000 and `max_tokens`, the output limit, as 128000. Image input, structured outputs, thinking and effort are all supported, with effort levels including `low` and `max`. The thinking entry is split by type:

```json
"thinking": {"supported": true, "types": {"enabled": {"supported": false}, "adaptive": {"supported": true}}}
```

So Claude Opus 4.8 supports the `adaptive` thinking type and does not support the `enabled` type. Photographs are covered by `"image_input": {"supported": true}`, and any thinking in her tool should be planned around `adaptive`.